Appliance repair technicians use a phone app that answers questions from a very long service manual. The developer's prompt opens with the technician's name and the current time, followed by the whole manual, and each question is slow to start.

Prompt caching is the Claude API lever for a long prompt that is read again on every call. It depends on ordering: static content goes first, and anything dynamic above the cache breakpoint (the point that marks the end of the cached part) reads cold. The fix is to put the manual at the top, set the breakpoint after it, and move the name, the time and the question below.

The same change on the app's short parts-lookup prompt may show no visible speedup. On a short prompt the gain in seconds can be too small to see, even where the cost saving is large.